The Zoom plugin's authentication-flows guide, part of the partner-built Zoom plugin in Anthropic's knowledge-work-plugins repository, lists four supported Zoom OAuth flows and pairs each with a use case. Server-to-Server OAuth serves backend automation, bots and integrations. Authorization Code serves user-facing web apps. Authorization Code + PKCE is listed for SPAs (single-page applications) and mobile apps. Device Code is listed for TV/IoT devices and CLI (command-line) tools.